The model × effort cost walk searches pairs of Claude model tier and effort level, called cells, for the cheapest one that meets a quality floor. On a measured frontier-hard eval, once the entry tier's medium-effort cell is the incumbent (the current best passing cell), the walk steps down to the mid tier's low-effort cell. If that fails, it steps right, to higher effort, into the mid tier's medium cell. The actual program ran that medium cell, which cost less than the incumbent but failed badly.